**Q: SEP-2243 is marked Final, so I figured it's the definitive reference for MCP's HTTP headers. Can I build from it alone?**

Final status does not make it the current authority. SEP-2243 (HTTP Header Standardization for Streamable HTTP Transport, created 2026-02-04) is preserved as a historical record of the design as it was accepted, and its original text was not rewritten when the protocol changed afterward. The authoritative, up-to-date requirements are in the current Model Context Protocol specification at https://modelcontextprotocol.io/specification and its changelog. One change already shows the gap: the SEP's test cases use `-32001` for the `HeaderMismatch` error, while the current specification uses `-32020` following PR #2907.